# Configuration audit: six advisor pairs, three rejected

A platform team keeps a list of jobs that use the Claude API advisor tool (beta). In each job the executor is the request's `model` and the advisor is the `model` inside the `advisor_20260301` tool definition. An invalid pair returns `400 invalid_request_error`, so the list was checked before release.

| Job | Executor | Advisor | Verdict |
|---|---|---|---|
| Tagging | `claude-haiku-4-5` | `claude-haiku-4-5` | Rejected |
| Summaries | `claude-haiku-4-5` | `claude-sonnet-4-6` | Valid |
| Triage | `claude-sonnet-5` | `claude-opus-4-6` | Rejected |
| Drafting | `claude-opus-4-6` | `claude-haiku-5-5` | Valid |
| Refactoring | `claude-sonnet-5-6` | `claude-sonnet-5-5` | Rejected |
| Review | `claude-opus-4-8` | `claude-sonnet-5-6` | Valid |

**Tagging.** Claude Haiku 4.5 can only execute. It is the one supported executor that cannot name itself as advisor, and no other executor takes it either.

**Summaries and Triage.** `claude-sonnet-4-6` advises only `claude-haiku-4-5` and `claude-sonnet-4-6`. `claude-opus-4-6` adds a single executor to those two, itself, so Sonnet 5 is out. No advisors have shorter lists.

**Drafting.** `claude-haiku-5-5` and `claude-sonnet-5` share one list of five executors: `claude-haiku-4-5`, `claude-sonnet-4-6`, `claude-sonnet-5`, `claude-haiku-5-5` and `claude-opus-4-6`. Moving this job to Opus 4.7 or 4.8 would break it.

**Refactoring.** `claude-sonnet-5-5` covers those five plus `claude-opus-4-7`, `claude-opus-4-8` and itself. It cannot advise Sonnet 5.6, Opus 5.6, Opus 5.5, Opus 5, Fable or Mythos executors.

**Review.** `claude-sonnet-5-6` covers the same eight executors as Sonnet 5.5 and also itself, which makes it a valid fix for Refactoring. It too is refused by Opus 5.6, Opus 5.5, Opus 5 and all Fable and Mythos executors.